A terminal splash screen that borrows too much

For a command-line tool that migrates databases, a developer wants a friendly startup banner. The tool's agent runs on Claude Managed Agents (beta), and he is a fan of Claude Code, so he recreates Claude Code's text-drawn artwork and styles his interface to resemble it. The tool has its own name, so he assumes all is well.

The name is only part of the rules. Anthropic's branding guidelines for partners integrating Claude Managed Agents also cover appearance: Claude Code-branded ASCII art is not allowed, and neither are visual elements that mimic Claude Code. His banner and the imitated styling both fall under that prohibition.

He should replace them with artwork and styling drawn from his own tool's brand. To credit Claude in the banner, he can use his existing agent name in the form "{YourAgentName} Powered by Claude".